"The request went through, so the history must be fine," reasons the developer of a veterinary clinic assistant on `claude-opus-5-6`. The assistant requests slow blood panel analyses. Its history holds a blank reply from Claude, followed by the finished panel.

With async tools on the Claude Messages API, a slow call is first answered with `"status": "running"`, and the outcome follows as a late result, a second `tool_result` with the same `tool_use_id`. The API accepts an empty response, one whose `content` has no blocks, ahead of that late result, so no error warns the developer. What can go wrong is Claude's next step: it might call `wait`, the tool that it uses when it has nothing to do until a result arrives, and not report the panel. Leaving the empty response out of `messages` is the recommended handling.